**BGR output in `ConvertYUV420ToRGB`**

`ConvertYUV420ToRGB`, the Windows example in the partner-built Zoom plugin in Anthropic's knowledge-work-plugins repository, finishes each pixel of a Zoom Video SDK frame in two steps. It clamps R, G and B to [0, 255], then writes three bytes per pixel into `rgbBuffer` in BGR order, which the example labels the Windows format. `yIndex` is the pixel's position, `y * width + x`.

```cpp
R = (R < 0) ? 0 : (R > 255) ? 255 : R;
G = (G < 0) ? 0 : (G > 255) ? 255 : G;
B = (B < 0) ? 0 : (B > 255) ? 255 : B;

rgbBuffer[yIndex * 3 + 0] = (unsigned char)B;
rgbBuffer[yIndex * 3 + 1] = (unsigned char)G;
rgbBuffer[yIndex * 3 + 2] = (unsigned char)R;
```